A command that appends rows to a table would add duplicates if it were stopped partway and then executed again from the beginning. Long turns in self-hosted Claude Managed Agents on Kubernetes and Docker Compose should avoid commands like that, and the agent should upload or push results along the way. The reason is the 1-hour sandbox limit: the tool call in progress at the cutoff reruns from the start in a new sandbox, or returns an error if your client had approved it.